**I'm new to MCP. When someone isn't logged in, my tool returns an error result saying "Please sign in." Won't Claude understand that and open the login?**

No. A refusal like this one never starts sign-in for a Claude connector:

```http
HTTP/1.1 200 OK

{"jsonrpc":"2.0","result":{"isError":true,"content":[{"type":"text","text":"Please sign in"}]},"id":1}
```

The HTTP request succeeded, so Claude treats `isError: true` as an application-level tool failure. It hands the error text to the model as the tool result and moves on, and the user gets no auth prompt. For lazy authentication, where sign-in waits until a protected tool is called, refuse the call in your HTTP handler with status `401` and a `WWW-Authenticate` header before the MCP SDK runs the tool.